Anthropic courses are self-paced courses that members of a team can take on their own time. For admins launching Claude in an organization, Claude Academy recommends sending the course catalog together with the launch announcement. The purpose is that everyone has a place to keep learning. This advice appears as "Share Anthropic courses" on the "Set up and govern Claude" page, which links to the catalog.